**Why deleting an Admin API key from PHP stopped being available**

PHP code that deleted an Admin API key lost that endpoint on 2026-12-21, when version 1.24.0 of the Anthropic PHP SDK removed it. Deletion had arrived only a week earlier, on 2026-12-14 in version 1.21.0, alongside reading, updating and listing Admin API keys. The same 1.21.0 release let callers narrow the API key list by type and principal and added the field `key_type`.